**SEP-2567's survey of client session scopes**

SEP-2567, a Model Context Protocol (MCP) proposal created 2026-03-11, described how deployed clients scoped their sessions at the time:

- ChatGPT created a fresh session for every individual tool call, and Claude.ai had done the same until shortly before.
- Most desktop and IDE clients created one session at application launch and kept it for the lifetime of the process.
- Web clients typically created one session per page load.

The proposal presented this variety as evidence that a session had no consistent meaning across hosts.